**Letting the server retry a Claude Sonnet 5.6 refusal**

To have a refused request retried without writing retry logic in the client, use server-side fallback, a beta feature on the platforms that support it. First consider whether the fallback model can take the request, because it must accept it too: mid-conversation tool changes, for instance, are not accepted by Claude Sonnet 5. Then opt in on the Claude Sonnet 5.6 request by sending the `server-side-fallback-2026-07-01` beta header and setting:

```json
"fallbacks": "default"
```